**Does Claude get my audio or a transcript when I dictate?**

*Q: I've always assumed that when I speak a prompt in the Claude mobile app, the recording itself is the prompt. Should I phrase things differently than when typing?*

A: The recording isn't what prompts Claude. With dictation on the Claude mobile apps, your speech is first converted to text. That text is then used to prompt Claude as if you had typed it out yourself. Suppose you say "suggest three names for a hiking club": those words, in written form, become the prompt, the same as if you had entered them on the keyboard. So think of a dictated prompt as a typed message that you happened to enter by voice.